The `ncr-writeup` skill in Anthropic's Claude for Manufacturing plugin gives each nonconformance report (NCR) a human-readable containment table listing where suspect parts are. Its quantity cell is built from the `checked` field, not from `qty`. A checked location with none on hand says "0 (checked)". An unchecked location says "not checked" with no number, and never "0 parts", because a zero there would be a false statement. According to the skill, the two are never the same cell.